**Q: Our Python service calls Claude through Amazon Bedrock. How do I get a second model to take over after a refusal? A colleague says to pass `fallbacks`.**

That advice doesn't apply on Bedrock. `fallbacks` is the Claude API's beta server-side option for re-running a refused request on another model within one call, and it is unavailable on Amazon Bedrock, Vertex AI and Microsoft Foundry. Anthropic's docs also don't list it for Claude Platform on AWS.

On all four of those platforms, use the client-side alternative: register `BetaRefusalFallbackMiddleware` on your SDK client. The difference is where the fallback logic lives. The `fallbacks` parameter travels with the request and the API handles the switch, whereas the middleware is attached to the client in your application.